**Q: I've worked on a few reformulation programs. What precedent research does Anthropic's clinical-trial-protocol skill do for a modified product?**

A modified approved product, such as a new formulation, dose, route or indication, goes to the 505(b)(2) research track. There the skill, from the anthropics/healthcare repository, tells Claude to query Drugs@FDA for similar approved products and to draw four things from those approvals. It gathers the approval history for the condition or indication, and it notes which changes from the reference product required new data. It also collects the bridging study designs used in precedent 505(b)(2) applications. Finally, it looks for prior 505(b)(2) approvals covering the same type of modification as yours.